A backend developer whose team hosts code on GitLab sees `terminal prompts disabled` in Claude Code. It appeared during a watch, Claude's follow-up on a merge request after `/ship` or `/steward`, because git couldn't ask him to sign in.

On any host other than GitHub, he opens a second terminal in the checkout and checks for a credential helper:

```bash
git config credential.helper
```

If that prints nothing or `cache`, he follows `git help credentials` to set up a helper that keeps his sign-in. Git's `store` helper saves the sign-in unencrypted on disk, which he should consider when choosing. Next he runs this and signs in when git asks:

```bash
git push --dry-run --no-verify origin HEAD
```

Setting up a helper ends the watch. He restarts it by typing `/steward` at the Claude Code prompt, repeating any `+botname` or base branch named earlier.